**Listing an agent's capabilities and resource files in a command**

Two things belong in a Claude Code slash command that starts a plugin agent: a description of what the agent can do, and references to the plugin files the agent relies on. In a sample deep code review command, those files are `${CLAUDE_PLUGIN_ROOT}/config/rules.json` and `${CLAUDE_PLUGIN_ROOT}/checklists/review.md`, both written with the variable that stands for the plugin's absolute path. The capabilities listed there are analysis of code structure, security issues, performance and best practices. This advice appears among the agent integration key points of plugin-dev's command-development skill.